Microsoft Purview label rules in Claude Enterprise Inference hooks catch mistakes, such as a member uploading a labeled file by accident. They run on the organization's AI security server as part of the beta file checks. They don't stop a member who sets out to get around them, because a sensitivity label is only text in the file, and anyone who can edit the file can change or remove it. The server shouldn't allow an upload only because no label was found. Before relying on a rule, test it with files that the organization labeled.